**Q: I check the drawing revision before every quote request. Am I right that the quality clause list needs the same check in Claude for Manufacturing?**

You are. The supplier-quote-request skill in the Claude for Manufacturing plugin tells Claude to quote against the quality clause list, meaning the requirements a supplier must meet to ship the part, at its current revision. A superseded clause list produces bids that are not valid, in exactly the way a superseded drawing does. The skill adds that the clause error is the harder one to catch. It is far less likely that anyone notices an outdated clause list, because, as its `quality-clauses.md` reference puts it, "nobody reads the clause list twice."